# Review notes on a Claude Enterprise mobile rollout plan

The plan under review uses Mobile app restriction, Claude's setting for blocking work accounts in mobile apps and mobile browsers.

**Plan: "Select Block all mobile apps in Organization settings > Capabilities > Claude mobile apps. Owners keep access."** The path is right, and a new or stricter restriction needs confirming. Owners aren't exempt, though. The setting covers every user, and a blocked owner can change it from a computer.

**Plan: "Give managers a role with No restriction."** Roles can add to the organization's restriction but can't loosen it. The most restrictive option applies, and one restricting role is enough to block someone. Keep the organization at No restriction instead, assign a restricting custom role to a group holding everyone but the managers, and set each group member to Custom on the Members page.

**Plan: "Create the role, pick a restriction, done."** Steps are missing from this Enterprise-only procedure. Create or open the role in Organization settings > Roles and choose an option on the Restrictions tab. New roles start with every capability, connector, and model the organization allows, and access adds up across custom roles, so switch off unwanted access before saving. Group assignment and the Custom role change must follow.

**Plan: "Test immediately."** Allow up to 15 minutes, and expect some already open things to run longer.

**Plan: "All phones are wiped."** This overstates the effect. Newer app versions may hide the organization and later remove its saved copy, including unsent drafts. Older versions are blocked, may show a generic error, and keep saved data. An offline phone keeps its copy. The user's account loses nothing.